Picking a model and a prompt on the basis of evidence, then continuing to check after launch, is a skill that Claude Academy teaches through evals. An eval here means a test built from your own cases whose result is a number you can decide from. The course that aims to leave you with both abilities, choosing from evidence and checking after launch, is "Introduction to Evals."